**Q: Once my buckets exist in Google Cloud, is EFS storage finished? And do I need a key?**

Creating buckets is half of it. Storage for Enterprise Frontier Safeguards (EFS, beta) on Claude models on Google Cloud (Google managed) has two parts: you create the buckets in Google Cloud, then you tell Anthropic to use them. Your own encryption key is optional, and if you make one it follows the same two parts.

Ahead of creating anything, turn on three services in each project that will hold a bucket or a key:

```bash
gcloud services enable \
  storage.googleapis.com cloudkms.googleapis.com iam.googleapis.com \
  --project=BUCKET_PROJECT_ID
```

If the key lives in a different project from the buckets, that project needs the services enabled too.